Gradient Labs, which builds AI customer support for financial institutions, was the subject of an Anthropic customer case study with two headline results. With Claude, the company achieved 80-90% resolution rates for automated customer support. The same case study reported customer satisfaction outcomes as high as 98%. A resolution in this context means a query handled end to end without human intervention.